**Q: I've run analytics teams for years, and my worry is an AI explaining a dip with a made-up story. What checks does the suggested Claude Tag data prompt build in?**

Several. In Anthropic's Claude Tag guide for startups, the starter instruction for a self-serve data channel in Slack tells Claude to look at recent incidents, releases and Slack discussions before it explains a change. For anything important, Claude is to share its plan or SQL before running it. Answers should keep what Claude verified apart from what it assumed, with open data quality warnings listed at the end. If someone spots a mistake, Claude drafts a fix for a data team member to review. When a question comes up twice, Claude suggests scheduling it.